A community library lets Claude renew loans through an MCP server, a program that offers Claude tools. Marek, the volunteer who wrote it, has listed the ways a renewal can go wrong, starting with a mistyped loan number, but isn't sure how to turn that list into code.

In version 2 of the MCP Python SDK, each problem a tool can run into needs two things. The first is a check that detects it, such as an `if` statement. The second is a `raise ToolError(...)` line with the error message inside the parentheses:

```python
from mcp.server.mcpserver.exceptions import ToolError

# Inside the renewal tool:
if response.status_code == 404:
    raise ToolError(
        "No loan has that number. "
        "Ask the reader to check the number."
    )
```

The `raise ToolError(...)` line stops the function and sends the message to Claude. Marek repeats this pair of check and raise for every item on his list.